At month end, IT administrator Grace has to tell her manager how many Zoom meetings took place, how many minutes they added up to, and how many participants joined. The Zoom plugin's minutes-calculation guide provides `getDailyUsageSummary(year, month)`, which requests `GET https://api.zoom.us/v2/report/daily` from the Zoom Reports API with `year` and `month` as parameters.

The response has a `dates` array with one entry per day. The function adds up three fields from every entry:

```javascript
const summary = response.data.dates.reduce((acc, day) => {
  acc.totalMeetings += day.meetings;
  acc.totalMinutes += day.meeting_minutes;
  acc.totalParticipants += day.participants;
  return acc;
}, { totalMeetings: 0, totalMinutes: 0, totalParticipants: 0 });
```

Alongside these totals it returns the `dates` array untouched as `dailyBreakdown`, so Grace can also show day-by-day figures.